`evals/golden.jsonl` is the end-to-end eval set in the support-desk example of Anthropic's single-agent-loop-kit. It contains nineteen tasks. Grading looks at two things: what the agent did, and what it told the customer. Every task also names the customer who is signed in, using a field called `customer`. The example is a support desk for Tamberwick Home, a made-up company.